**Q: I'm writing a handler for Claude's text editor tool. What operations does it need to cover?**

Your handler needs four: `view`, `str_replace`, `create` and `insert`. The text editor tool, named `str_replace_based_edit_tool` in the Claude API, is a client-side tool, so Claude requests an operation and your application performs it. Claude names the operation in the `command` field inside the `input` object of a `tool_use` content block. All four commands also carry a `path`, which points to the file or directory involved:

```json
{
  "type": "tool_use",
  "id": "toolu_01A09q90qw90lq917835lq9",
  "name": "str_replace_based_edit_tool",
  "input": {"command": "view", "path": "primes.py"}
}
```

Branch on `command`: `view` reads a file or lists a directory, `str_replace` swaps one string for another, `create` writes a new file, and `insert` adds text at a chosen line.